`@opentelemetry/sdk-trace-node` doesn't allow the newer `@opentelemetry/api` that `@opentelemetry/exporter-trace-otlp-http` needs from version 0.300.0. In a TypeScript project tracing the Anthropic SDK, importing the exporter then fails with "Named export 'SeverityNumber' not found". To keep `@opentelemetry/sdk-trace-node`, install an earlier exporter:

```bash
npm install @opentelemetry/exporter-trace-otlp-http@"<0.300"
```

To use the latest exporter, replace `@opentelemetry/sdk-trace-node` with the following packages and register your tracer provider with them:

```bash
npm install @opentelemetry/api @opentelemetry/sdk-trace @opentelemetry/context-async-hooks @opentelemetry/core
```